Don't count on a later rollback if zero data retention (ZDR) lands on the wrong Google Cloud project: your company has no way to reverse it, and Anthropic's account team might not either. Its reach can be wide, extending to any project linked to your company, even one linked after you accept the Platform Zero Data Retention terms, and possibly to models those terms leave out. The project's own Google Cloud retention setting might not prevent this. All of this describes Claude Models on Google Cloud (Google managed).